A support operations manager, Chidi, learns that agents are locked out of Claude only when they complain. She has started a tally sheet of names and lost days to argue for bigger budgets.

On a usage-based Claude Enterprise plan, the "Blocked by a spend limit" section at the top of Organization settings > Usage replaces that sheet with three metrics. "Blocked right now" counts the users currently locked out because they reached a spend limit, and clicking it reveals who they are. "Near their limit" counts the users approaching their spend limit, which lets Chidi act before the complaints arrive. "Member-days lost this month" totals the days of blocked usage across the organization this month and compares that with the same day last month. Organizations without usage-based seats see only how many members are blocked or near their limit right now.